**Validating a config file at startup**

A planetarium's show-script generator reads its model ID from a config file that several staff members edit. The developer wants the service to refuse to start if the chosen model isn't supported for continuing a paused script.

The check is whether the model supports Resumable Messages, the beta feature (header `resumption-2026-10-08`) that resumes a paused turn with a token. Fourteen models do:

- Opus: `claude-opus-5-6`, `claude-opus-5-5`, `claude-opus-5`, `claude-opus-4-8`
- Sonnet: `claude-sonnet-5-6`, `claude-sonnet-5-5`, `claude-sonnet-5`
- Haiku: `claude-haiku-5-5`
- Fable: `claude-fable-5-2`, `claude-fable-5-1`, `claude-fable-5`
- Mythos: `claude-mythos-5-2`, `claude-mythos-5-1`, `claude-mythos-5`

The validator should compare exact IDs instead of family names. `claude-haiku-5-5` is the only Haiku model on the list, and `claude-opus-4-8` is the only entry from before version 5.